To find the document and pages behind a statement by CAIS's assistant, CAISey, take the number in brackets beside it and look in the same answer's `citations` list for the entry with that `citation_number`. Three fields there identify what is cited: `file_name` for the document, `page_numbers` for its pages and `citation_id` for the citation itself. This is how markers like `[1]` work according to the CAISey rules in the Claude for Financial Advisors plugin.